**Q: My understanding is that the TRES wallet upload skill doesn't let Claude skip the existing-wallet check, even if I'm clearly adding brand-new addresses. Correct?**

Yes. The tres-wallets-upload skill in the TRES Finance plugin for Claude Code calls itself "a strict sequential checklist". It tells Claude to follow every step in the written order without skipping, merging or reordering any, and to verify that the current step is fully complete before moving on. It names three steps involving API calls as mandatory: the schema fetch, the existing-wallet check and the batch mutation. These may not be skipped to save time or because the results seem obvious. If Claude catches itself about to skip a step, the skill says to stop and execute that step first.